Rewriting paths, altering headers, buffering responses, caching responses, and retrying an accepted `POST` are all ruled out when proxying to a self-hosted Claude Managed Agents server on Kubernetes. Requests have to arrive with the path and headers the client sent, and replies have to flow back without buffering or caching. A `POST` that one of the servers has taken may not be sent a second time. These requirements apply to whichever ingress or load balancer terminates TLS for the `cma-server` Service.